**SearchFit SEO's skills**

The SearchFit SEO plugin for Claude Code includes 11 skills that its listing calls auto-activating, meaning that the relevant skill turns on automatically in response to a request. They are SEO audit, technical SEO, on-page optimization, broken link detection, internal linking, schema markup, content strategy, content briefs, keyword clustering, AI visibility tracking and content translation. SEO stands for search engine optimization.